**Questions and answers: why litigation-legal's setup interview waits**

The litigation-legal plugin in anthropics/claude-for-legal has a cold-start-interview skill that writes a practice profile, the file from which its intake, status and drafting skills take their settings.

*How many questions may Claude ask at once?*
Two or three per turn, measured in answerable prompts. Bundling does not evade the limit, since the skill states that "One question with 5 subparts is 5 questions." If the questions do not fit on one screen, there are too many. Where it can, Claude should use structured tap-through questions, which need no scrolling or typing.

*What happens when a question needs a written reply?*
Claude announces "This one needs a typed answer — I'll wait" and does not advance until the user responds. The skill singles out the case-theory section of the firm-associate path, the branch for people producing briefs and discovery work at a firm, as the place where this counts most. Paraphrasing a half-answer there and moving on is ruled out.

*Is there a check before the profile is saved?*
Yes. Claude reviews every captured answer and lists questions that were skipped, got placeholders or produced a contradiction. It then says: "Before I write your practice profile, here's what's still open: [list]. Want to fill any of these now, or leave them as placeholders?" and waits.

*Can a missed question simply be left blank?*
No. Silent gaps are forbidden, and each `[PLACEHOLDER]` marker should record the user's own decision to skip. The `LIMITED DATA` footer does not excuse unasked questions either; it applies only when seed documents, the uploaded exemplars such as a seed brief, are thin.